Pasting a key into the conversation may look like a quick fix when an agent in Claude Managed Agents (beta) needs to authenticate and a vault credential doesn't fit, say on a self-hosted sandbox where `environment_variable` credentials are not yet supported. Avoid it, and avoid adding the key to the system prompt as well. A custom tool run by your orchestrator covers that case. Keys placed in user messages or the system prompt persist in the session's event history.